**Q: I set the `auto` permission policy on my Claude Managed Agents toolset, so tool calls never wait for me, right? My Ruby session seems stuck anyway.**

Calls can still wait under `auto`. When that policy reaches no determination about a call, the call pauses for your decision, just as calls do under `always_ask`. Tool calls show up in the session stream as `:"agent.tool_use"` or `:"agent.mcp_tool_use"` events, and `event.name` identifies the tool. A paused call has `evaluated_permission` equal to the Symbol `:ask`:

```ruby
client.beta.sessions.events.stream_events(session.id).each do |event|
  case event.type
  in :"agent.tool_use" | :"agent.mcp_tool_use"
    puts "[Using tool: #{event.name}]"
    puts "Waiting for a decision" if event.evaluated_permission == :ask
  else
    # ignore other event types
  end
end
```

Answer each paused call by sending a `user.tool_confirmation` event.